**Q: If I mark an allowed workspace folder as read-only in Claude Desktop, it's fully locked everywhere in the app, right?**

Not everywhere. The setting you mean is `allowedWorkspaceFolders[].mode`, an enum subfield on each entry of the `allowedWorkspaceFolders` managed key. Claude Desktop v1.26832.0 (2026-08-06) introduced it.

Setting `mode` to `ro` makes that folder read-only in Cowork. Code handles it more narrowly and enforces the restriction for file tools only. So `ro` gives you a read-only folder in Cowork, but you should not count on it in Code for anything other than file tools.